Before letting the sales team build pitch decks with Claude, a finance lead at a logistics startup looks through the admin settings for a place to allocate each person a quota for presentations. She finds none.

No such quota exists on Claude Team and Enterprise plans. Decks are artifacts, and artifacts, including designs, decks, and docs, count toward each user's existing usage limits. Admins have no separate artifact allowance to provision.

Those limits are shared with the rest of Claude, including Claude Code. A sales engineer who builds a deck in the morning and works in Claude Code in the afternoon draws on the same limits for both. Her planning should therefore cover each person's total Claude usage, with decks, designs, and docs counted inside it.